**Q: Our Claude for Government profile has had just `bootstrapUrl` and `disableDeploymentModeChooser` for a while. Is that still enough as Claude Desktop updates?**

It is not enough on Claude Desktop 4.16336.0 or later. Those versions require `deploymentMode` set to `3p`, which keeps the app on Claude for Government. Earlier versions read `disableDeploymentModeChooser`, the key that hides the claude.ai sign-in option, so add the new key without removing the old one. On Windows the pair looks like this:

```text
"disableDeploymentModeChooser"="true"
"deploymentMode"="3p"
```

Linux needs more care. Add `"deploymentMode": "3p"` to `/etc/claude-desktop/managed-settings.json` only once the device runs 4.16336.0 or later, because earlier versions treat a key that they don't recognize in that file as an error.